**I've got a few setup checks I want to run when my Claude Code skill loads, and cramming them into one backticked line is ugly. Is there a multi-line option?**

There is. The inline `` !`<command>` `` form has a block counterpart for multi-line commands: a fenced code block opened with ` ```! `. Put it in the body of the skill's `SKILL.md`:

````markdown
## Environment
```!
node --version
git status --short
```
````

This is still dynamic context injection. Claude Code runs the commands before sending the skill content to Claude, and the output takes the place of the block. In this example, Claude sees the Node version and the short git status under the Environment heading rather than the commands.